A shopper complains that the automated agent at Nadia's shoe store stopped halfway through an exchange. Nadia, the support supervisor, has to explain what happened, but the chat transcript alone doesn't tell her which steps the agent took behind the scenes or why it quit.

Her store runs on Richpanel, and the Richpanel AI connector for Claude, listed in the Claude marketplace, is built to answer this. Richpanel describes the capability as "See why the AI did what it did." For a given conversation, the connector shows every tool that Richpanel's AI called, what was approved or gated, and why it stopped. Nadia asks Claude about the shopper's conversation and reviews those three things. That gives her the AI's tool calls and its reason for stopping, which is what she needs to answer the complaint.